**Where agent-written code runs without a sandbox**

Files, the network, other programs, environment variables, credentials and other sessions are all blocked for one piece of agent-written code in self-hosted Claude Managed Agents. An interpreter does the blocking, and no sandbox surrounds that interpreter. The code in question is the dynamic workflow script (beta), which an agent writes to start many agents and merge their results. It executes inside the server's process, and it is the only agent-written code that runs there.